Elena administers laptops at an architecture firm where staff applied their Claude Desktop configuration themselves. To stop coding sessions from running on the laptops, she plans a quick fix: create a fresh settings file with a single line in it and push it out before lunch.

She has the right place in mind. When users applied the configuration locally, `disableDesktopLocalSessions` goes in Claude Code's managed settings, set to `true`. The step carries a risk, though: new Claude Code managed settings can replace Claude Desktop's policy, including the sandbox. A file meant to add one restriction could displace policy that she expects to remain.

Elena should follow Anthropic's procedure for adding a key to Claude Code managed settings rather than improvise the file. She should also confirm first that `sshHostAllowlist` allows the hosts her users need, so that they can still start SSH sessions.